**`state` as a one-time value in the Zoom plugin**

The OAuth state-parameter page of the Zoom plugin, a partner-built Claude plugin in anthropics/knowledge-work-plugins, treats `state` as a one-time-use value. `state` is the random parameter that protects an OAuth flow from Cross-Site Request Forgery (CSRF). In the example callback, once the returned state has been verified, the code removes the stored copy from the session and only afterward proceeds with the token exchange.

```javascript
// Clean up state (one-time use)
delete req.session.oauthState;

// Proceed with token exchange
const tokens = await exchangeCodeForToken(code);
```